One shared configuration file feeds every deployment of a museum-audio scriptwriting tool, and it attaches the same beta flags everywhere. On the Google Cloud deployment, resends to the backup model come back as 400 errors.

That deployment uses Claude Models on Google Cloud (Google managed), where the `fast-mode-2026-02-01` beta should not be sent. A standard-speed request carrying it returns a 400 error. In client-side fallback, where SDK middleware retries a refused request on another model, the middleware's retry would send the beta again, so a standard-speed retry fails. The same advice applies to retry code that you write yourself.

Dropping the beta costs nothing, because fast mode does not need it on this platform. The developer should strip `fast-mode-2026-02-01` from the Google managed configuration, then set `speed` to `null` on each middleware entry or delete `speed` from hand-written retries.